# Briefing: How the Claude Cookbooks Capabilities Guides Handle Evaluation

**Background.** The guides in the `capabilities` directory of the Claude Cookbooks (anthropics/claude-cookbooks on GitHub) each explore one capability where, according to the directory's README, Claude excels. Alongside potential use cases and prompt engineering techniques for optimizing results, every guide discusses approaches for evaluating Claude's performance. What evaluation looks like differs by task, as three guides show.

**Generated SQL.** "Text-to-SQL with Claude" turns natural language into complex SQL queries by means of prompting techniques, self-improvement, and retrieval-augmented generation (RAG). Its evals, meaning evaluation tests, check syntax, data correctness, row count, and more. The guide covers both measuring the accuracy of the generated queries and improving it.

**Question answering over domain knowledge.** "Retrieval Augmented Generation with Claude" adds domain-specific knowledge to Claude through RAG. After building a system from scratch and optimizing its performance, the reader creates an evaluation suite. The measures the README names are precision, recall, and overall accuracy in question-answering tasks, and it states that techniques like summary indexing and re-ranking can significantly improve them.

**Summaries.** "Summarization with Claude" explores how Claude summarizes and synthesizes information from multiple sources. Its techniques include multi-shot, domain-based, and chunking methods, and it offers strategies for long-form content and for multiple documents. Here the README describes evaluation less mechanically than it does for SQL, saying that evaluating summaries "can be a balance of art, subjectivity, and the right approach!"